Whether Claude Opus 5.5 does more or less work per coding task than Claude Sonnet 5.5 has no single answer. Anthropic held Sonnet 5.5 at its default on 478 SWE-bench Pro problems. In one configuration Opus 5.5 worked slightly more per task, cost about twice as much, and solved about 5 percentage points more. In another it needed a little over a third of the cache reads (cached prompt tokens) and a little over half of the output tokens. What differed was the Claude Platform's effort level: `medium`, the Opus 5.5 default, in the first and `low` in the second.